**ELA rubrics in k12-teacher-skills**

The ELA (English language arts) rubrics in the evals of Anthropic's k12-teacher-skills repository are grounded in the science of reading. They look for any unsupported practices that should be removed from lessons. ELA is one of the subjects, alongside math, science and social studies, into which these rubrics for AI-generated K-12 classroom materials branch.